Priscilla maintains build scripts for a research lab. Her Python agent finished reformatting several files, its client is closed, and she now wants the old versions back. File checkpointing in the Python Claude Agent SDK handles this, as long as it was enabled on the original session and she kept two values: `session_id` from the `ResultMessage`, and `checkpoint_id`, the user message UUID that marks the restore point. She opens a new client that resumes the session, sends an empty prompt to open the connection, then rewinds inside the response loop and breaks:

```python
async with ClaudeSDKClient(
    ClaudeAgentOptions(enable_file_checkpointing=True, resume=session_id)
) as client:
    await client.query("")  # Empty prompt opens the connection
    async for message in client.receive_response():
        await client.rewind_files(checkpoint_id)
        break
```

Modified files return to their content at that checkpoint, and files the agent created are deleted. Creating, moving, or deleting directories isn't undone, and the conversation history stays intact.